# Transcript critique: one afternoon with a Claude Fable 5 data assistant

Three moments from an illustrative interactive session show where prompt changes would help Claude Fable 5.

**Opening request:** "Clean up the sales export."

No reason is given, so the model must infer one. Claude Fable 5 tends to perform better when intent is stated, since context lets it link the task to relevant information. Following the template of larger task, audience, need and request:

```text
I'm working on the quarterly forecast for the regional managers. They need totals they can compare across territories. With that in mind: clean up the sales export.
```

**Hours later:** "I'll now rebuild the totals." The turn ends with no tool call.

Late in a long session, Claude Fable 5 occasionally announces an action without performing it, or asks permission it does not need. Typing "continue" fixes it. To set expectations in advance, a checkpoint instruction can limit pauses to destructive or irreversible actions, real scope changes, and input only the user can supply.

**Closing message:** "dedupe → region-remap → fix-B applied, see earlier note."

After many tool calls, Claude Fable 5 can slip into arrow chains, implementation detail, technical phrasing, or references to thinking the user never saw. A communication-style addendum in the prompt mitigates this. It tolerates shorthand between tool calls but treats the final message as the reader's first look at the work. The outcome leads, then the one or two things the user must provide. The addendum asks for complete sentences, spelled-out terms, no arrow chains, no hyphen-stacked compounds, no invented labels such as "fix-B", and a plain-language clause for each identifier. Its tie-breaker reads: "If you have to choose between short and clear, choose clear."